mastodon-hashtag-discovery-plan, a skill in the Claude marketplace plugin Mastodon Posts Skills - Automations.app, chooses a small set of hashtags relevant to the audience and plans ethical organic discovery on Mastodon. The listing sets three limits on how it works: no scraping of accounts, no manufacturing of trends and no overclaiming of fediverse reach.